The Code with Claude San Francisco event page, at claude.com/code-with-claude/san-francisco, became a place to watch the event's talks once the May 6, 2026 event was over. Anthropic posted 19 recordings there. The page announces "That's a wrap on SF" and invites visitors to pick a track and watch the talks, including the opening keynote and "What's new in Claude Code."